**Q: I'm new to resuming turns, and my input token counts look bigger on the follow-up calls even though I added no new user text. What am I missing?**

The model's own earlier output is part of the input now. With Resumable Messages, a Claude API beta feature, a resuming request is the call that continues a paused turn. On that call, the earlier output that the model sees is billed as input.

This includes the incomplete block, meaning the block of output that was unfinished when the turn stopped. It counts toward `input_tokens` on the resuming request. The same text is not counted toward `output_tokens` a second time. When you estimate a resumed turn, budget input for the earlier output as well as for your original prompt.